`supplier-escape-to-alternate-source` is a skill in Anthropic's Claude for Manufacturing plugin, kept in the GitHub repository anthropics/claude-plugins-official. It is the plugin's Chain 5, a cross-area chain that starts with a nonconformance traced to purchased material and runs through to an alternate-source RFQ (request for quotation). Three member skills do the work in a fixed order:

`ncr-writeup` → `root-cause-capa` → `supplier-quote-request`